**Q: Before I recommend Teaching AI Fluency to my faculty, I'd like to know who wrote it. I figured it was produced purely in-house by Anthropic staff. Were any actual educators involved?**

Two professors were involved as partners. Teaching AI Fluency, the Claude Academy course on teaching and assessing AI fluency, is the result of a long partnership between Anthropic and professors Rick Dakan and Joseph Feller. Dakan is from Ringling College of Art and Design, and Feller is from University College Cork. The course is based on The AI Fluency Framework by Dakan and Feller, and it builds on their experience training fellow educators and teaching that framework to their students.